**Q: We installed the Claude for Manufacturing plugin a while ago, and since then our shift pattern moved and our labour cost went up. Is there a special command to go back into setup, or was that a one-time thing?**

Setup can be run again, and plain phrases trigger it. The plugin's onboarding skill is used on a first session, and also when someone says things like "our shifts changed," "update our labour rate," "change our margin," "we added a plant" or "reconfigure." First-time phrases include "set us up," "get started" and "configure the plugin." Remarks about systems and files bring it up too, such as "which of our systems can you reach" and "here are our documents." For your two changes, "our shifts changed" and "update our labour rate" are the listed wordings.